**Q: How do I let an MCP client read one specific document by ID, and what should my Python code do if someone asks for an ID that doesn't exist?**

Use a templated resource, which is a Model Context Protocol (MCP) resource with a parameter in its URI, and check the ID before returning anything. In the MCP Python SDK:

```python
@mcp.resource(
    "docs://documents/{doc_id}",
    mime_type="text/plain"
)
def fetch_doc(doc_id: str) -> str:
    if doc_id not in docs:
        raise ValueError(f"Doc with id {doc_id} not found")
    return docs[doc_id]
```

The SDK parses `doc_id` from the requested URI and passes it in as a keyword argument. When the ID is missing from `docs`, the server's collection of documents, the function raises a `ValueError` whose message names that ID. Otherwise it returns the document's contents as a string, and `mime_type="text/plain"` hints to the client that the data is plain text.